# Design note: which permission mode a Claude Code cloud scheduled task run uses

Cloud scheduled tasks in Claude Code (formerly routines, in research preview) keep working when your laptop is closed, which raises the question of who approves actions during a run. The answer depends on how the run starts. This note covers runs on Anthropic's cloud, not tasks in an organization's self-hosted environment.

**A new session with auto mode available.** The session begins in auto mode. A classifier model takes over decisions that would otherwise wait for you, allowing some actions and blocking others.

**A new session without auto mode.** Auto mode can be unavailable, for example when the organization turned it off or when the task's model doesn't support it. The run then keeps the permission mode it launched in.

**A continued thread in a project.** Inside a project, a run can pick up an existing thread instead of starting a new session. Such a run takes the permission mode that the thread is in at that time.

## Auto mode can still pause

A task shouldn't be planned on the assumption that auto mode always runs to the end unattended. A run can stop and wait for an answer to a permission prompt in cases such as these:

- The action is one that prompts even in auto mode, such as an action matching an ask rule.
- Blocks have accumulated to auto mode's repeated-block thresholds, after which a prompt can appear in the run's session.

To answer, go to the task's detail page and open the run, which opens as a full session.